Previously imported cookies and site data do not vanish from Claude's built-in browser when a Team or Enterprise organization blocks further imports. They last until they expire or the user clears their browsing data. New imports are refused by the desktop app and the import option disappears for users, though signing in to sites directly remains possible. This is the result of turning off cookie import with the **Import cookies from other browsers** setting.